No one watches the output of a nonprofit's grant-proposal drafter. A background worker sends Claude the brief and stores the result. Its developer assumed streaming was only for chat windows and would mean writing a handler for every event.

Streaming is the recommended default in the Claude API Python SDK, background jobs included. Opening the request with `messages.stream()` and calling `.get_final_message()` returns the complete response and gives timeout protection, with no need to handle individual events.

```python
with client.messages.stream(
    model="claude-opus-5-6",
    max_tokens=64000,
    messages=[{"role": "user", "content": f"Draft a grant proposal: {brief}"}]
) as stream:
    response = stream.get_final_message()

print(response.usage.output_tokens)
```

`brief` is the project description. There is no loop at all: the SDK assembles the text, tool inputs and usage, and the worker reads `response.content`. The helper matters, because passing `stream=True` to `messages.create()` yields raw events and does no final-message accumulation.